**Troubleshooting: spreadsheet trackers that Claude builds from email**

**The search brings back emails that are not relevant.**
Check how the request was worded. "Find important emails" gives Claude little to filter on. Replace it with a description of sender, subject matter or time frame, such as "emails from speakers about their session needs" or "customer emails mentioning billing issues in the last week." Claude filters better as you supply more context about what matters.

**Replies came in under different subject lines, and I am not sure Claude can find them.**
Exact keyword matches are not required. Claude understands context, so it can find related messages in a connected inbox even when people changed the subject or answered in an old thread. It still needs clear direction, so explain what you sent, roughly when, and how people responded.

**The spreadsheet looks plain, with no colors or formulas.**
You may be looking at the preview in the chat, which shows basic structure only. The formulas, color-coding and formatting are in the actual spreadsheet file. Download it and open it to see the complete output and to keep editing.

**Totals stay the same after I add a row.**
The totals may be hardcoded, meaning typed in as static numbers. Ask Claude to rebuild those parts with dynamic formulas that update automatically:

```
The speaker count and session totals should use formulas like =COUNTIF()
and =SUMIF(), not static numbers. When I add new speakers or update session
types, I need everything to recalculate automatically.
```